**Running plain `ant apply` to reconcile tracked files**

`ant apply` needs no path once a project has a lockfile. Invoked by itself (`ant` CLI 1.30.0 or later), it reconciles each file that `claude-lock.json` tracks against the matching Claude API resource, which makes it the usual command after edits. In a terminal session it does one more thing: it lists resource files located under the lockfile's directory that the lockfile doesn't track yet, and it offers to add them.

```bash
ant apply
```